**Creator livestream on Android with Zoom Video SDK: the plugin's scenario lets co-hosts moderate too, right?**

Yes. The "Creator live session app" scenario gives moderation controls to both the host and the co-host, and it pairs those controls with a hand-raise queue. It is the second of five high-level Android scenarios in the `video-sdk` skill of the Zoom plugin, a partner-built Claude plugin for Zoom integrations in Anthropic's knowledge-work-plugins GitHub repository. The scenario has one more point, about the display: updates to participant tiles are event-driven, meaning the app refreshes the tiles in response to events.